**True or false: six statements about Admin API availability**

Two kinds of organization use Anthropic's Admin API: Claude Console (Claude Platform) and Claude Enterprise (claude.ai). Judge each statement before reading its answer.

**1. Each organization type has its own base URL.**
False. One set of endpoints lives under `https://api.anthropic.com/v1/organizations/`. What differs is the Admin API key each type authenticates with and the subset of endpoints it can reach.

**2. Members and invites are handled by separate Console and Enterprise endpoints.**
False. The member and invite endpoints are identical for both types.

**3. A Claude Console organization can create groups.**
False. Group endpoints are exclusive to Claude Enterprise. The custom-role endpoints are too, and they only read.

**4. A Claude Enterprise organization can manage workspaces, API keys and rate limits.**
False. Those endpoints are open to Claude Console organizations and closed to Claude Enterprise.

**5. The IP allowlist works for both organization types.**
True, with a condition: it is in beta for each of them.

**6. Every Claude Enterprise organization can use every Enterprise-only endpoint, and none is in beta.**
False on both counts. Plugins, project tags, Claude Tag, spend limits and Claude Academy enrollments belong to Claude Enterprise and are unavailable to Claude Console. Among them, project tags and Claude Tag are in beta. Claude Academy enrollments carry an exception as well, since organizations that have HIPAA readiness enabled cannot use them.